**Can Claude explain a diagram embedded in a PDF?**

Yes. A prompt such as "Explain the flow shown in the diagram and how the surrounding paragraphs describe it" is answerable because the Claude API passes the model a picture of every page together with that page's extracted text. With an active model like `claude-opus-5-6`, the reply can use visual and textual content alike. The capability belongs to PDF support, which is built on vision and is subject to the same limitations as other vision work.